**Precautions for the Claude Tag removal request**

The removal request of the Claude Tag API has no undo, so two tasks come ahead of it. First, check the Slack channel in claude.ai, since configuration that the API doesn't show, such as the channel's list of plugins, is deleted too. Second, export every transcript that has to be kept. Those transcripts identify the channel by its agent ID. This API is in beta and available only to Claude Enterprise organizations.